# How to find and authorize a new Claude Tag agent on Google Cloud

Use these steps when a Google Cloud identity connected through Claude Tag's federated agent access works in existing channels, fails in a new one, and your rules list exact subjects. A subject is the value in Claude's identity token that identifies the agent. Proceed only if Claude should use the connection in that channel.

1. **Turn on the logs.** The subject appears in the Cloud Audit Logs entry for the sign-in, but Google leaves those logs off by default. Enable Data Access audit logs for two APIs: the Security Token Service API and the API that Claude calls.
2. **Have Claude repeat the request.** With logging on, ask Claude to send the failing request again from the new channel.
3. **Copy the full subject** from the log entry. If it still can't be found, contact Anthropic.
4. **Verify it.** The value has to start with your organization's **Subject prefix**, `wimse://identity.anthropic.com/org/<your organization ID>/agent/`. Stop here if it doesn't, and leave it out of your rules.
5. **Consider whether the channel is shared.** After a public channel is shared inside your Enterprise Grid, its agent ID becomes usable by other sessions, for example those in other public channels shared in the same manner. Adding that subject admits tokens from all of them.
6. **Update every rule that lists agents.** That can include an attribute condition, an IAM grant, and a VPC Service Controls rule.
7. **Ask Claude to retry.**

An AWS role follows the same pattern of finding, verifying, adding, and retrying. The difference is the log, since the subject for an AWS role is in the CloudTrail entry for the sign-in.